**"One model owns the conversation"**

The CLAUDE.md of anthropics/commerce-agents, the reference repository for shopping and merchant agents on Claude, opens its design rules with this line: "One model owns the conversation; a rule goes in a tool description, the prompt, or a skill by how often it applies." The first half puts a single model in charge of the conversation. The second half gives three possible homes for a rule and one criterion for choosing among them, which is how frequently the rule comes into play.